# Briefing: The Practice Profile in `ai-governance-legal`

**Subject.** The AI Governance plugin in Anthropic's claude-for-legal repository works from a practice profile, a file that records a team's positions and house style. It lives at:

```
~/.claude/plugins/config/claude-for-legal/ai-governance-legal/CLAUDE.md
```

**Layout.** The file opens, by convention, with a section headed `## Company profile`. That block is reusable: anyone running other `-counsel` plugins can copy it over and skip entering the same context again.

**How it changes.** The profile is not fixed after setup, and it gets better as the plugin is used. When an output rests on a default that ought to be tuned, the skill that produced it says so. There are three ways to update the profile:

- Re-run setup.
- Edit the file directly.
- Tell a skill to record a new position.

**Where positions are applied.** Vendor AI review is one workflow that measures a document against the team's positions. The command takes a vendor or a file, as in the README's example:

```
/ai-governance-legal:vendor-ai-review openai-terms.pdf
```

Its output goes through the agreement term by term against those positions, proposes redlines, and lists gaps to escalate.

**Roles.** The setup interview asks whether the team is a builder, a deployer, or both, and the plugin handles the obligations of builders apart from those of deployers. For a team that is both, the skills ask which role applies to each task.

**Caution.** All outputs, including vendor redlines, are drafts for attorney review. A lawyer reviews, verifies and decides.